For practice, or for an emergency on the day of an event, the Agent Battle event server (anthropics/cwc-workshops) can be run with no cloud account by putting the current machine behind a cloudflared quick-tunnel. The weakness is that a dead tunnel means a changed URL, exactly the failure the workshop's architecture was built to avoid, so this route is kept to those two uses. It is hosting option D, and the script that does it is `host.sh`.